**I live in the terminal. Can I hook my nightly Claude Code review task up to GitHub pull requests without going through the web editor?**

Yes, on Claude Code v2.1.225 or later. Begin by installing the Claude GitHub App from https://github.com/apps/claude on the repository you want to subscribe to. Next, in a CLI session, ask Claude to attach a GitHub trigger to a cloud scheduled task you already have (scheduled tasks were formerly called routines and are in research preview):

```text
/schedule add a GitHub trigger to my nightly review for pull requests opened in acme/webapp
```

Once the trigger is added, Claude answers with a link to the task that the trigger fires. Keep the order in mind: the app install comes first on the CLI path, and `/web-setup` doesn't take care of it.